**Guarding against destructive MCP deletions in Claude Code**

Deletions made through Model Context Protocol (MCP) tools can be reviewed in Claude Code by a PreToolUse hook of type "prompt". The matcher "mcp__.*__delete.*" selects the tools to check. Three questions are posed, about intent, reversibility and backups, and approval is to be given only when the deletion is safe:

```
Deletion operation detected. Verify: Is this deletion intentional? Can it be undone? Are there backups? Return 'approve' only if safe.
```

Anthropic's plugin-dev plugin documents this as Pattern 5, MCP Tool Monitoring, in the file references/patterns.md of its hook-development skill.